**Q: My Claude Managed Agents agent needs to look up orders, and only my backend knows how. Can it call my own code?**

Yes, that is the purpose of custom tools. In Claude Managed Agents, a custom tool is for the case where your own app must answer the agent's tool calls. You define three things for each one: a name, a description, and an input schema for the arguments. An order lookup might be named `lookup_order`, described as returning an order's status, with a schema that takes an order number.

The handler code that performs the lookup belongs to your app, so writing it is your job. Add custom tools only when your app has to respond. Shell and file work is covered by the prebuilt `agent_toolset_20260401`, and services like GitHub or Slack connect through MCP servers.